**Q: I'm building a host app. Can it learn which models a deny list blocks, and whether a machine's policy failed to load, without my reimplementing Claude Code's logic?**

Version 0.3.323 of the Claude Agent SDK for TypeScript added a feature for each need, and both were marked alpha. The first is `matchDeniedModels()`, which tells a host which models a `deniedModels` list blocks. It uses Claude Code's own entry rules, so you don't have to write the matching yourself. The second is `machinePolicy.didNotLoad`, found in the result of `resolveSettings()`. It tells a host when a machine policy source may be there and did not load. Note the word "may": the field does not confirm that a policy source exists.